**Q: As an admin, can I control whether MCP tool approvals persist, and how long a tool call may run? This is Claude Desktop on a third-party deployment.**

Both are covered by Connectors keys in the managed configuration of Claude Desktop on 3P (third-party deployments). `mcpPersistentAlwaysAllowEnabled` is named "Allow persistent tool approvals", and write tools have a separate key, `mcpWriteToolsAlwaysAllowEnabled` ("Allow persistent approvals for write tools"). For scheduled tasks, `mcpScheduledTaskApprovalLifetimeDays` is the "Scheduled-task tool approval lifetime". The timeout for calls to MCP (Model Context Protocol) tools is `mcpToolTimeoutSec`, which the app labels "MCP tool call timeout". All four of these keys also work with the Admin Console.